Can an admin later swap in a newer AWS KMS key for a workspace, or go back to having none? On Claude Platform on AWS the answer is no in both cases, because a key stays with its workspace for good once attached. The same action also enables Access Transparency on the workspace when it isn't already enabled, and disabling it afterwards isn't possible. Both outcomes come from attaching a key under customer-managed encryption keys (CMEK).